Game masters using a tabletop dungeon generator report that some room descriptions end sooner than expected. The developer has set both a length cap and a custom marker at which Claude should stop writing, and cannot tell which setting is responsible, or whether Claude was simply done.

The `stop_reason` field of the Claude API response separates the three cases. `max_tokens` means the output hit the request's `max_tokens` limit, and the remedy is to raise that limit or use streaming. `stop_sequence` means generation hit the custom stop sequence. Both point at something the developer configured. `end_turn` is different: Claude finished its response naturally, and neither setting cut it off.

With the TypeScript SDK:

```typescript
if (response.stop_reason === "max_tokens") {
  console.log("Cut off: increase max_tokens or stream");
} else if (response.stop_reason === "stop_sequence") {
  console.log("Hit the custom stop sequence");
} else if (response.stop_reason === "end_turn") {
  console.log("Finished naturally");
}
```